# Reviewer's Briefing: Checking a CLAUDE.md Against the Four Key Principles

The claude-md-improver skill belongs to the claude-md-management plugin in Anthropic's claude-plugins-official repository on GitHub. Its templates.md file states four key principles for CLAUDE.md content and describes the sections such a file can hold. A reviewer can read the two together.

**Concise.** The content should be dense and human-readable, one line per concept when possible. The Key Files template has this form, with each important path and its purpose on a single line:

```markdown
## Key Files

- `<path>` - <purpose>
- `<path>` - <purpose>
```

**Actionable.** Commands should be copy-paste ready. This bears on Testing, which lists each test command alongside what it tests and then notes the project's testing conventions or patterns.

**Project-specific.** A CLAUDE.md should document patterns unique to the project, not generic advice. Code Style is defined this way, as the project's own coding conventions, including preferences for one option over another. Workflow records development workflow patterns, such as when to do something and the preferred approach for a task.

**Current.** All information should reflect the actual state of the codebase. A reviewer can compare Architecture, a directory tree with a purpose comment beside each directory that shows Claude where things live, with the directories that exist. The same check suits Environment, which names the required environment variables, gives each one's purpose and lists setup steps:

```markdown
## Environment

Required:
- `<VAR_NAME>` - <purpose>
- `<VAR_NAME>` - <purpose>

Setup:
- <setup step>
```